`expansion-update` is the skill in the Employment Legal plugin for Claude that updates the status of an international expansion project already in progress. As described in the plugin's marketplace listing, it does three things: it recalculates what is now unblocked, it flags anything overdue, and it surfaces the next priorities for the project.